A customer support outsourcer has Claude reading its help desk through two setups: a Kubernetes install for one team and a single Docker Compose host for another. The operations lead wants the update rolled out cleanly, and the second team can't pause mid-shift. Both setups are MCP tunnels in Claude Enterprise, now verified and prepared, and the next step is applying the change.

On Kubernetes, she uses the new release's chart version and digest and records both, because later changes to the install need them. For the lone Docker Compose host, she picks the procedure that applies the change with no gap, which keeps a single host serving. The Kubernetes install uses the ordinary procedure for applying a change. She finishes each install by testing the tunnel with a tool call.